An administrator who wants to know how active each of the organization's projects was on one day needs three things: a Claude Enterprise plan, an API key granted the `read:analytics` scope, and a call to the right analytics route. That route returns one set of activity metrics per project, ordered by project ID by default, and hands back a cursor for fetching further pages. In the Claude API it is the beta endpoint called Get Project Usage, reached with `GET /v1/organizations/analytics/projects`.